**Q: Zoom Meeting SDK + React Native. First step?**

Wrap the app's tree with `ZoomSDKProvider` when the app bootstraps. That is step one of the runtime flow recommended by the Zoom plugin for Claude, a partner-built plugin in the anthropics/knowledge-work-plugins repository on GitHub. In that flow the provider is in place before anything else happens with the Zoom Meeting SDK. Initialization through `initSDK` comes after it, followed by the `isInitialized()` check, and only then joining or starting a meeting. In the plugin's picture of the layers, `ZoomSDKProvider` sits directly beneath the React UI and above the JavaScript wrapper, `ZoomSDK.ts`.